The plugin-dev toolkit's plugin-settings parsing reference gives two ways to handle a list field such as `list: ["item1", "item2", "item3"]` in the frontmatter of a `.claude/plugin-name.local.md` file. For simple checks, it extracts the list as text and runs a substring test, `[[ "$LIST" == *"item1"* ]]`. For proper list handling, it converts the list to a JSON array with yq, which must be installed (`brew install yq`), and iterates with jq. `FRONTMATTER` holds the YAML block.

```bash
LIST=$(echo "$FRONTMATTER" | yq -o json '.list' 2>/dev/null)

echo "$LIST" | jq -r '.[]' | while read -r item; do
  echo "Processing: $item"
done
```